Before connecting a library's catalog tools to an agent, a developer budgets a week to write a protocol adapter and expose an internal server publicly. The catalog server speaks only an older transport, and the holds server sits on a private network.

Neither server is shut out of Claude Managed Agents (beta). It connects to remote MCP (Model Context Protocol) servers that expose an HTTP endpoint, and it reaches private MCP servers through MCP tunnels. The holds server can therefore connect through a tunnel.

An MCP server should support MCP's streamable HTTP transport. Servers that only support the SSE transport still work through an automatic fallback, so the catalog server needs no adapter. SSE is deprecated, which makes streamable HTTP the transport to choose for any new server the library builds. Servers are declared on the agent through the MCP connector.